A parent on a school advisory committee wants to know how an education company decides which AI gets to talk with her ten-year-old. She asks whether anyone tries to break it first.

MagicSchool, a K-12 AI platform, says that it does. Chris Rohlfs, its Staff Data Scientist for AI Trust, Safety, and Quality, told Anthropic that every model goes through extensive red-teaming before it enters the platform. Red-teaming means deliberately probing a system to find where it fails. Rohlfs singled out the student-facing tools as the place where the stakes are highest. For those tools, he said, Claude "has consistently been the strongest choice," most notably for its high performance against MagicSchool's own safety benchmarks. The parent should read that as MagicSchool's assessment, drawn from the testing that the company itself runs.